"Running" describes the state of an async tool call on the Messages API between its first answer and its last. An async call is one whose first `tool_result` has `status: "running"`. It remains running until its final result, a `tool_result` block without `status: "running"`, is present in `messages`. The API doesn't report which calls are running, so the application keeps track of them. The feature works on Claude Opus 4.8 and newer models. Adding this block to `messages` ends the running state of `toolu_01`:

```json
{ "type": "tool_result", "tool_use_id": "toolu_01", "content": "Build succeeded." }
```